Six, seven, and seven correct answers out of 25: those were Claude Sonnet 5's three runs when 1,862 rows of a liquor-sales CSV sat directly in the prompt, a mean of 26.7%. Anthropic ran the test with thinking disabled, because the in-context setup could not finish at the default setting, and used a 4,000-token output cap with no prompt caching. For aggregate questions of this kind, the Claude API has another route: upload the file with the Files API and use the `code_execution_20260120` tool.